**Q: Our API account is years old, so the preserved thinking restrictions don't touch us, right? We're about to move to Claude Fable 5.2.**

They will once you move. On Claude Fable 5.2 and Claude Mythos 5.2, preserved thinking applies to all API accounts, whatever their creation date. The Messages API checks that each thinking block, an encrypted record of Claude's reasoning, comes back with the same system prompt, tools, and messages that produced it, and by default returns an error otherwise.

The exemption you have in mind is limited to Claude Fable 5.1, Claude Opus 5.5, Claude Sonnet 5.5, and Claude Haiku 5.5, where accounts created before August 31, 2026 (00:00 UTC) are unaffected. Review any code that rewrites earlier turns before migrating.